The Message Batches API accepts requests that include Claude's web search tool, which gives Claude access to real-time web content. Pricing for those searches matches the pricing for searches made in regular Messages API requests. On the Claude API that rate is $10 USD per 1,000 searches, with token costs for search-generated content charged on top.